Having no stored key of yours to rotate or leak is the result of authenticating each call with a signed token that expires quickly. Anthropic keeps nothing long-lived that opens your systems. Rotation still takes place on Anthropic's side, for the keys it signs tokens with, and verifiers follow those keys. Claude Tag works this way for systems connected through Federated agent access.